**Troubleshooting: `invalid_client` or `invalid_request` during MCP authorization with a URL client ID**

*Symptom.* A Model Context Protocol (MCP) client uses a Client ID Metadata Document, meaning that its `client_id` is an HTTPS URL pointing to a JSON description of the client. The user gets an error response with `error=invalid_client` or `invalid_request`, and no consent page appears.

*What happened first.* In the flow that the MCP proposal SEP-991 describes, the client sent an authorization request such as this one:

```
client_id=https://app.example.com/oauth/metadata.json
redirect_uri=http://localhost:3000/callback
```

The authorization server authenticated the user, recognized the URL-formatted `client_id`, and issued a GET to that address. The JSON that came back carries fields like `client_id`, `client_name` and `redirect_uris`. The server then validated it, and a failed validation leads to these errors.

*What to check.* The server validates four things:

- **Identifier match.** Compare the `client_id` in the document with the URL. A document at `/oauth/metadata.json` whose `client_id` ends in `/oauth/client-metadata.json` does not match.
- **Redirect URI.** Confirm that `http://localhost:3000/callback` is among the allowed `redirect_uris`.
- **Structure.** Confirm that the document structure is valid.
- **Trust policy.** Find out whether the server allows the client's domain. Open servers can take any HTTPS `client_id`, but protected servers can restrict access to trusted domains or specific clients, so a correct document can still be refused.

*Where the rules live.* SEP-991 ("Enable URL-based Client Registration using OAuth Client ID Metadata Documents", Standards Track, created 2025-07-07 by Paul Carleton and Aaron Parecki) is Final and records the accepted design only. The current MCP specification and its changelog hold the authoritative requirements.